# Connectors in the Claude Enterprise Connectors API

A Connector is a remote MCP (Model Context Protocol) server that an organization has added for its members. It arrives by one of four routes: from the connector directory in claude.ai, as a custom connector entered by URL, through approval of a Connector Request, or by Anthropic adding it.

The Connectors API exposes these records. It is in beta and serves Claude Enterprise organizations only. Claude Platform (Claude Console) organizations cannot use it, and neither can organizations with HIPAA readiness enabled.

## The listing

The List Connectors endpoint, `GET /v1/organizations/connectors`, returns the organization's Connectors with the most recently added first. A connector that has been removed does not appear. The response also leaves out what each RBAC Role grants for a connector; that information is on a separate endpoint, List Connector RBAC Roles.

## Identifying fields

Each object in the listing describes itself with these fields, among others:

- `type` is always `connector`.
- `id` is a tagged ID that begins with `mcpsrv_`.
- `created_at` is an RFC 3339 datetime that records when the organization added the connector.
- `name` is the display name, and it is null when the name cannot currently be read.
- `installation_source` is `directory` if the connector was added from a directory listing, and `custom` in every other case.
- `directory_connector` holds the directory listing that the connector came from, and it is null for a custom connector.
- `managed_auth` is a boolean that tells whether managed sign-in through the organization's identity provider is on.

Because `name` and `directory_connector` can both be null, code that displays a connector needs a fallback, and `id` is always a string.